**The SWA template for Kubernetes ends in `sa/<service-account>`. Is that the Anthropic service account I pick in the Claude Console?**

No, it is the Kubernetes service account of your pod. The default Idira Secure Workload Access (SWA) template on Kubernetes is:

```text
spiffe://<trust-domain>/<node-group>/ns/<namespace>/sa/<service-account>
```

When spiffe-helper fetches the JWT-SVID (the short-lived token carrying the SPIFFE ID) for the Claude API, SWA identifies spiffe-helper itself. The values you fill in therefore describe where spiffe-helper runs, which on Kubernetes means the pod's namespace and its Kubernetes service account. The completed ID goes into the Workload Identity Federation rule's `subject_prefix`. The Anthropic service account appears elsewhere in that rule, as `service_account_id` under `target`.